**Q: I assumed all the search providers take a normal Bearer token, so I was going to paste one into `headers` for our Brave setup in Claude Desktop on 3P. Is that right?**

No, on both counts. In a `websearch` entry of `managedMcpServers` (the bundled web search connector), every provider except `custom` needs an auth header, and the header name differs by provider:

* Brave: `X-Subscription-Token`
* Exa: `x-api-key`
* Tavily: `Authorization` (Bearer …)

The API key is also a credential, so it shouldn't be stored in `headers`. Point `headersHelper` at a script that prints the header as a JSON object to stdout. For Brave, the script's output looks like this:

```json
{"X-Subscription-Token": "<your Brave API key>"}
```